Tool runner streaming, which delivers each turn of Claude's tool-use loop as a stream of events, is supported in six Claude SDKs: Python, TypeScript, C#, Go, Java and Ruby. The PHP SDK does include the tool runner, the beta helper that executes tools and manages conversation state, but that PHP runner cannot currently stream. A PHP application can still use the runner and iterate over complete messages.